`mcp_servers` is the array on a Claude Managed Agents (beta) agent that declares its MCP servers. An entry has three parts: a `type`, which is `"url"` in the example, a `name` that must be unique among the agent's servers, and the server's `url`. The array is a top-level field of the CreateAgent body and holds up to 20 entries.

```json
{
  "mcp_servers": [
    {
      "type": "url",
      "name": "github",
      "url": "https://api.githubcopilot.com/mcp/"
    }
  ]
}
```